Enterprise plans have to opt in to one Claude capability that Pro, Max, Ultra and Team plans receive automatically. With it, a user starts a task on a phone and Claude carries on working in the cloud. Anthropic's Claude product overview page sets out this split between plans under the question "Can I assign tasks from my phone?"